**Q: I'm a member of our Claude Console organization, not an Admin. The project is over. Can I delete the org myself?**

You can't. Only Claude Console Admins can request deletion of a Claude Console organization, so a member holding any other role has to hand the job to someone with the Admin role. Ask one of your organization's Admins to do it from the Organization page in Console settings (platform.claude.com/settings/organization), logged in to their Console Admin account. Remind them that deleting the organization affects every member, so everyone in it should be notified beforehand and any necessary data should be backed up. After seven days the deletion can't be reversed.